Backend automation against the Zoom REST API, with no consent screen shown to a user, corresponds to the app type called Server-to-Server OAuth. Actions taken per user, where that user gives consent, correspond to the other type, User OAuth (authorization_code / PKCE). The distinction between these two kinds of Zoom OAuth app is drawn by the Token + Scope Playbook, a troubleshooting document in the rest-api skill of the partner-built Zoom plugin for Claude.